Anthropic's pitch-deck skill, found in the financial-services GitHub repository, gives typical type sizes for the body of an investment banking slide. Block content, meaning bullet points and body text, is 11-14pt regular. Table column headers are 10-12pt bold, and the cells in a table's body are 9-11pt regular. Footnotes, which carry sources and notes, are 8-9pt italic. The skill presents these as typical ranges to be adjusted to the specifications of the template being filled.